How long can missed writes wait before they're gone? For an Amazon S3 bucket used as customer-owned storage in the Enterprise Frontier Safeguards (EFS) beta, the answer depends on the platform. Anthropic removes Sealed Safety Data it couldn't recover roughly 72 hours from when it was sent, and that figure belongs to Claude Platform. A shorter limit can apply elsewhere, which is why you should contact your Anthropic account team as soon as a failure shows up on Claude Platform on AWS.